Bito's AI Code Review Agent examines pull requests using Claude's context window, looking at the diffs, the relationships between files and the architectural patterns involved. It comments on code quality at a semantic level, spots anti-patterns and flags potential security flaws. Its suggestions arrive as comments inside the pull request and within the engineering team's Git workflows.